A redacted memory version is a historical snapshot in a Claude Managed Agents memory store (public beta) whose content has been scrubbed. Redaction reaches beyond the text: along with `content`, it clears the hash in `content_sha256`, the size in `content_size_bytes`, and the file location in `path`. Every other field on the version is left in place, which preserves the audit trail of the acting party and the timestamps. The Python SDK call is:

```python
client.beta.memory_stores.memory_versions.redact(version_id, memory_store_id=store.id)
```